**Q: For PagerDuty's raw incident analytics I figured I'd page through with `offset`, like I do on `GET /incidents`. Will that work?**

That endpoint pages differently. The pagerduty-api skill in Anthropic's claude-tag-plugins repository describes `POST /analytics/raw/incidents` as cursor-paginated: each response contains a `last` value, and you pass it back as `starting_after` in the body of the next request.

```json
"starting_after":"<last value from the previous response>"
```

The endpoint returns per-incident rows with derived metrics. Like PagerDuty's other analytics endpoints, it is available on some plan tiers only.